**`target`, `url` and `text`: inputs of three browser members**

`target` is the parameter of `left_click` in the Claude API's browser use tool (`browser_toolset_20260801`). It holds either an element reference obtained from `read_page` or `find`, or a viewport coordinate. `navigate` reads `url`, and `type` reads `text`. A Python stub for the click separates the two target forms:

```python
def click(target):
    if target["type"] == "ref":
        return f"clicked {target['ref']}"
    return f"clicked at ({target['x']}, {target['y']})"
```

A real executor replaces these return strings with actual browser automation.